**Decision guide for Claude Code plugin authors and project maintainers**

Each situation below points to a behavior that Claude Code introduced between versions 2.1.71 and 2.1.75.

**You want to test a local build of a plugin that is also installed from a marketplace.** Load it with `--plugin-dir`. As of 2.1.74, the local dev copy overrides the installed plugin that shares its name. If managed settings force-enable that plugin, the override does not happen.

**You want to drop a project-scoped plugin for yourself only.** Run `/plugin uninstall`. Starting with 2.1.71, it records the disabling in `.claude/settings.local.json` and leaves `.claude/settings.json` unmodified, so your teammates are not affected.

**A plugin's MCP server seems to be missing.** Open the `/plugin` menu. Version 2.1.71 began skipping plugin-provided servers whose command or URL matches a server configured by hand, and the menu shows each suppression.

**A hook asks for confirmation and you need to know who defined it.** Read the permission prompt. Since 2.1.75 it displays the hook's origin as settings, plugin or skill.

**You expected an async hook to report that it finished.** Use `--verbose` or transcript mode. Version 2.1.75 suppressed those completion messages by default.

**You want notes in CLAUDE.md that auto-injection leaves out.** Put them in an HTML comment, `<!-- ... -->`. From 2.1.72 such comments are hidden from Claude when the file is auto-injected. They stay visible if the file is opened with the Read tool, so they are hidden on one path only.